The near-limit workflow for Claude Enterprise combines two APIs to find members before their spend limit blocks them. It begins at the cost endpoint of the Usage and Cost Analytics API, which supplies month-to-date spend for each member. Next, it requests effective caps from the Spend Limits API in batches, covering just the top spenders or everyone above a dollar threshold. A member flagged as close to the cap can be handled in three ways: raise the cap with `POST /v1/organizations/spend_limits`, approve a pending increase request if the member has one, or contact the member.